**Tagging a customer's Bedrock request from Python**

A travel app written in Python wants each Claude request it sends through Claude in Amazon Bedrock (`bedrock-mantle`) attributed to the customer it serves. The customer's user profile ID goes in as one more argument beside the model, token limit and messages:

```python
from anthropic import AnthropicBedrockMantle

client = AnthropicBedrockMantle(aws_region="us-east-1")

message = client.messages.create(
    model="anthropic.claude-opus-5-5",
    max_tokens=1024,
    messages=[{"role": "user", "content": "Suggest a weekend in Lisbon."}],
    user_profile_id="uprof_011CZkZCu8hGbp5mYRQgUmz9",
)
```

The class doing the work is `AnthropicBedrockMantle`, imported from `anthropic`. Use its latest version, which moves the ID into the request body.